Exporting `ANTHROPIC_ADMIN_KEY` gives a Console Admin API key its own environment variable, so it does not overwrite a Compliance Access Key when both key types for Claude's Compliance API are provisioned:

```bash
export ANTHROPIC_ADMIN_KEY=sk-ant-admin01-...
```

The Compliance API cURL examples read `$ANTHROPIC_COMPLIANCE_ACCESS_KEY`. Substitute `$ANTHROPIC_ADMIN_KEY` for it when you call the Activity Feed with the Admin API key.